The Models API is the part of the Claude API that describes the models themselves. For each model it returns live capability data: the size of the context window, the maximum number of output tokens, and support for features such as thinking, vision, effort and structured outputs. Since the data is live, the Models API takes priority over a cached or static table of models whenever a developer needs current information about what a Claude model can do.